**IP allowlist size limits via the Claude Admin API? Can I add one giant CIDR?**

Three size limits apply to the IP allowlist endpoints (beta, header `admin-ip-allowlist-2026-10-22`):

| Limit | Value |
| --- | --- |
| Ranges in the list | 1,000 |
| Ranges added plus ranges removed in one request | 450 |
| Broadest range that you can add | `/8` for IPv4, `/32` for IPv6 |

A single giant range works only up to `/8` or `/32`, and anything broader has to be split. The 450 figure counts additions and removals together, so adding 300 ranges and removing 200 in one request is too many. A range or list that already exceeds these limits is allowed to stay. If you remove an over-limit range, though, you can't add it back.